**How long the wait tool must remain available**

The contents of `messages` decide this, and the state of the calls doesn't. While a Claude Messages API conversation includes a result marked `status: "running"` or a late follow-up result, the wait tool is required past the final message, including when all those calls are over. Withdrawing it with `tool_removal`, or displacing it by defining a custom `wait` tool through `tool_addition`, brings a 400 error reading `must leave the wait tool available after its last message`.